**Q: I'm porting a Zoom RTMS transcript handler from Node to Python. The callback takes the same three arguments in both, doesn't it?**

It doesn't. In the Zoom plugin's RTMS SDK quickstart, the JavaScript `onTranscriptData` callback takes `(data, timestamp, metadata)`, while the Python one takes four arguments, `(data, size, timestamp, metadata)`. Python also decodes the text with `data.decode('utf-8')`, where JavaScript uses `data.toString('utf8')`. Registration differs too: the Zoom RTMS Python SDK attaches callbacks to an `rtms.Client()` with decorators such as `@client.onTranscriptData`, `@client.onJoinConfirm` and `@client.onLeave`.

```python
client = rtms.Client()

@client.onTranscriptData
def on_transcript(data, size, timestamp, metadata):
    text = data.decode('utf-8')
    print(f'[{metadata.userName}]: {text}')

@client.onJoinConfirm
def on_join(reason):
    print(f'Joined: {reason}')

@client.onLeave
def on_leave(reason):
    print(f'Left: {reason}')
```

When porting, add the `size` parameter in second position.